The engine's own path check in a Claude Desktop SSH remote session compares a file read, search, or edit against `allowedWorkspaceFolders`. It is available on Linux and macOS hosts to a Claude Code engine started by Claude Desktop 6.6395.0 or later. A call inside the allowed folders goes on, subject to the read-only entries and the session's permission mode. A call outside them fails. In a session that runs in its own git worktree, an edit outside that worktree fails too.